The infringement-triage skill in the ip-legal plugin of Anthropic's claude-for-legal repository states that it never concludes infringement or non-infringement. This heads its list of things it does not do, where the entry reads: "**Conclude infringement or non-infringement.** Ever. The loudest guardrail." What the skill produces instead is a flag list of factors, each with a direction, for an attorney to judge.